**How should the description at the top of a plugin's SKILL.md be phrased?**

The skill-development skill in the plugin-dev plugin for Claude Code calls for third-person format with specific trigger phrases, which are the exact phrases users would say that should trigger the skill. The description sits in the YAML frontmatter, the metadata block that opens SKILL.md. Its template has `name`, `description` and `version` fields:

```yaml
---
name: Skill Name
description: This skill should be used when the user asks to "specific phrase 1", "specific phrase 2", "specific phrase 3". Include exact phrases users would say that should trigger this skill. Be concrete and specific.
version: 0.1.0
---
```

The placeholders are replaced with concrete wording from real requests.